**Self-test: five true-or-false statements about Resumable Messages**

Each statement concerns Resumable Messages, the beta feature of the Claude API in which a long assistant turn pauses, returns a resumption token, and continues in a later request.

**1. "Only `max_tokens` can cause a pause."** False. The API can also pause a turn and return a token when the response stops at the server timeout or with `pause_turn`.

**2. "Every response that stops early gets a token."** False. The feature is intended for long responses, and a short response might come back without a token.

**3. "One resuming request always finishes the turn."** False. A resuming request can pause as well. When the output is large relative to `max_tokens` or the server timeout, the turn can need several resuming requests. At each pause, an application that resumes by hand adds the newly completed blocks and sends the newest token.

**4. "With an SDK's auto-resume helper, one returned response means one billed request."** False. For calls through `client.beta.messages` in Python, the helper `BetaAutoResumeMiddleware` enables the feature, sends the beta header, and merges the output of all the requests into one response. Its stream doesn't repeat what came before a pause. The API still bills every one of those requests, so a turn with two resumes is billed as three requests.

**5. "After automatic resuming, the application should still inspect the last response."** True. The helper has a limit on resuming requests for each turn. A turn that uses up that limit, or that receives no resumption token, can end unfinished.